A theater-ticketing company wants one small Python module that reports two things: what Claude traffic the whole company is allowed, and what has been set specially for the box-office bot's workspace. The first draft hand-builds HTTP requests and tracks `next_page` itself.

The Python SDK exposes both reads of the Rate Limits API on `anthropic.Anthropic()`, and iterating either result fetches more pages automatically:

```python
import anthropic

client = anthropic.Anthropic()

org = client.organization.rate_limits.list()
workspace = client.organization.workspaces.rate_limits.list(
    "wrkspc_01JwQvzr7rXLA5AGx3HKfFUJ"
)

for rate_limits in (org, workspace):
    for entry in rate_limits:
        for limit in entry.limits:
            print(entry.group.type, limit.type, limit.value)
```

The first call gives organization-level limits. The second takes a workspace ID and, by default, gives only that workspace's overrides. The client reads an Admin API key from `ANTHROPIC_API_KEY`; keys scoped to a single workspace don't work.